Marcus tutors high-school chemistry and pays for Claude Pro to draft practice problems. While browsing Anthropic's Privacy Center, he came across instructions on viewing and accepting a data processing document and wondered whether they described his own subscription.

Those instructions concern Anthropic's Data Processing Addendum (DPA), and they are written for Anthropic's commercial products, for example Claude for Work and the Claude API. Under them, the DPA is automatically part of the Commercial Terms of Service and is accepted together with those terms, while use of Claude via a third-party platform is governed by that platform's terms of service. Claude Pro, like Claude Free, is a consumer product, and Anthropic addresses consumer products separately. Marcus should follow the link that the DPA article provides for consumer products to find the guidance meant for his plan.